**HTTP client override names across Anthropic SDK languages**

*We maintain wrappers in several languages. What is the setting called in each one for swapping out the transport layer?*

You set it when you create the client, and the name differs by language:

| SDK | Setting |
| --- | --- |
| Python | `http_client` |
| TypeScript | `fetch` |
| C# | `HttpClient` |
| Go | `option.WithHTTPClient()` |
| Java | `ClientOptions.builder().httpClient()` |
| PHP | `requestOptions: ['transporter' => $httpClient]` |

Ruby is the exception. The Anthropic Ruby SDK has no such replacement at client creation; `Anthropic::Client.new` takes a `proxy` option. Whichever language you use, the replacement HTTP client does not bypass registered middleware, since a request reaches it only after each middleware's "before" code has run.